**Users keep messaging us "what does R-2291 mean?" after Claude blocks them. How do we fix this?**

That question is the symptom of a known pitfall in Inference hooks, the Claude Enterprise feature in which your AI security server returns an allow or deny verdict on governed requests. The `deny_reason` your server sends is displayed to the blocked user, so a scanner code like R-2291, which only your team can interpret, leaves them stuck.

Replace it with an instruction about what to change, such as which kind of content to take out. Compare:

- Unhelpful: "R-2291"
- Helpful: "Your message contains an access key. Delete the key and send the message again."

The text is truncated at 500 characters, so put the instruction first.